**`allowed_hosts`: scope after October 7, 2026**

`allowed_hosts` names the hosts that a Claude Managed Agents cloud environment with `limited` networking can reach. On October 7, 2026 it started to apply to the `web_search` and `web_fetch` tools too. The tools gain access to a host when you add it to the list, and that same entry opens the host to the sandbox. Neither `allow_package_managers` nor `allow_mcp_servers` contributes any host for the two web tools. The list does not restrict them in self-hosted environments or under `unrestricted` networking.